Anthropic's Customer Support plugin, a plugin for support teams that is designed primarily for Cowork and also works in Claude Code, takes two commands to install. The first adds the `anthropics/knowledge-work-plugins` repository as a plugin marketplace, and the second installs the plugin from that marketplace under the name `customer-support`.

```
claude plugin marketplace add anthropics/knowledge-work-plugins
claude plugin install customer-support@knowledge-work-plugins
```